A slug in the `matter-workspace` skill of Anthropic's commercial-legal plugin (claude-for-legal repository) is the name of a matter's folder, written in lowercase with hyphens, such as `acme-msa-2026`, `zenith-renewal` or `vendor-xyz-nda`. When a user runs `/commercial-legal:matter-workspace new <slug>`, the skill tells Claude to confirm that the slug is not already present in `matters/<slug>/` or `matters/_archived/<slug>/`. If it is, Claude is to ask the user to pick a different one.